A dog groomer has never written office phrases to her regulars, and one stock line would tell them someone else was typing. She wants to know which phrases drafts will avoid.

The inbox-manager skill in Anthropic's Small Business plugin lists lines for Claude never to write, calling them tells that someone other than the owner wrote the message:

- "I hope this email finds you well"
- "Just circling back" / "Just following up" / "Touching base"
- "Per my last email"
- "I wanted to reach out"
- "Please don't hesitate to reach out"
- "At your earliest convenience"
- "As per our discussion"

Her own preferences rank higher. If the owner's voice profile, the shared record of how the owner writes, lists its own never-dos, those take priority over this list.